Mei copied a reusable instruction template into her lab's Python server, and now her editor flags the name `base` as undefined in two places: the return type and the return statement. The function looks right otherwise.

She is missing an import. In a Python Model Context Protocol (MCP) server, prompts are pre-written instruction templates, and the message types they use, such as `base.Message` and `base.UserMessage`, come from the base module. The server file has to import it:

```python
from mcp.server.fastmcp.prompts import base

@mcp.prompt(
    name="format",
    description="Rewrites the contents of the document in Markdown format."
)
def format_document(
    doc_id: str = Field(description="Id of the document to format")
) -> list[base.Message]:
    prompt = f"Reformat the document {doc_id} with markdown syntax."
    return [base.UserMessage(prompt)]
```

With `from mcp.server.fastmcp.prompts import base` in place, Mei can annotate the function with `list[base.Message]` and wrap her text in `base.UserMessage`.